An Anthropic Workspace's `external_key_id`, the ID of its customer-managed encryption key (CMEK) configuration, is a write-once field. After a key is attached to a Workspace, it cannot be detached or replaced. Rotation is still possible, but it happens on the underlying key in the cloud KMS (key management service), and the `external_key_id` stays the same. The Anthropic Terraform provider documents this behavior for its `anthropic_workspaces` data source.